An administrator used to issuing keys and managing members in the Claude Console has to look elsewhere after moving to Anthropic's AWS Marketplace API offering. Membership is controlled in AWS IAM. Keys are generated in the AWS Console, and requests can use AWS credentials as the alternative to a key. Developers will also find that the Anthropic SDK has a distinct client class for this offering, Claude Platform on AWS.